After a long evening of flaky Wi-Fi, a pub-quiz host app stops reconnecting to its Claude Managed Agents session and logs a 400 error. The cause is in the retry code, which appends `event_deltas[]=agent.message` to the same URL on every attempt, so the list keeps growing.

The `event_deltas[]` query parameter turns on event deltas, the beta live previews of agent output (header `managed-agents-2026-04-01`). A stream request carrying it is rejected with a 400 in two cases:

- It supplies more than 100 values.
- Any value is something other than `agent.message` or `agent.thinking`.

The quiz app hit the first case. Building the URL fresh for each connection, with one entry per wanted event type, solves it. The second case would appear if someone tried to preview another event type, such as `session.status_running`, which the parameter does not accept.